`managedMcpServers` entries add up by name across matching policies when a Claude apps gateway uses `policy_mode: layered` and runs gateway v2.1.321 or later. After that upgrade, users can end up with more MCP servers than before, along with the credentials held in those servers' `headers`. An empty value in a policy's `cli` or `code` block stops that block from taking any servers from the policies below it:

```yaml
- match: { groups: [eng-contractors] }
  cli:
    managedMcpServers: {}
```